An IT lead at an architecture firm must decide whether staff may let Claude run code, and she wants a list of the safeguards actually built in.

For Claude's code execution and file creation feature, Anthropic has applied these technical mitigations:

- Task duration and the time a single sandbox container can be used are limited, to avoid loops of malicious activity.
- Sandbox environments are isolated and never shared between users.
- Network, container and storage resources are intentionally limited.
- A prompt injection classifier detects malicious prompt manipulation and stops execution if it finds any.

Anthropic has red-teamed the feature and keeps a continuous process of security testing and red-teaming. It still encourages organizations to evaluate these protections against their own security requirements when deciding whether to enable it. On Team and Enterprise plans, an owner sets the feature in Organization settings > Capabilities.